**Q: My Claude Code plugin has a validation hook and a commit command. The command doesn't call the hook itself, right? It just fires on its own?**

Right. The command-development reference in Anthropic's plugin-dev plugin states that hooks execute automatically on events. A command's role is to prepare state for the hook, and the reference advises documenting the hook interaction in the command. Its example is a commit command with this frontmatter:

```markdown
---
description: Commit with pre-commit validation
allowed-tools: Bash(git:*)
---
```

The body stages changes with `git add $1` and commits them with `git commit -m "$2"`, where `$1` and `$2` are the first and second arguments. It closes with the note "This commit will trigger the plugin's pre-commit hook for validation" and an instruction to review the hook output for any issues.